To be named on a trial's manuscript, a person contributes substantially to its conception or design or to acquiring, analyzing or interpreting data, drafts or critically revises the text for intellectual content, approves the final version, and agrees to be accountable for all aspects. Investigators and key contributors can qualify, and a sponsor's representative can too, provided the same bar is met. Disagreements over authorship go to the steering committee or principal investigator. These are the International Committee of Medical Journal Editors (ICMJE) criteria as applied in preliminary protocols from Anthropic's clinical-trial-protocol skill.